Full provenance on every artifact is one of the design choices Anthropic names for its research app Claude Science. Figures, tables, reports, and notebooks are treated as first-class objects rather than files to dig up afterward. Each one has four layers of history: a human-readable description of what was done, the exact reproducible code that produced it, the conversation and the reasoning that led there, and a snapshot of every package and version used.